For 325 seconds, a self-hosted Go SDK worker in the Claude Managed Agents beta can wait on an unresponsive MCP server that it wraps, if its MCP client lacks a timeout. No error tool result is produced for the hung call before that time has elapsed. What cuts the wait off in Go is the tool call limit of the worker, the backstop for this case.